Structured outputs, a feature that includes `strict: true` on tools, are turned off for Claude Fable and Claude Mythos models in organizations that use customer-managed encryption keys (CMEK) on Claude Platform. Other models aren't subject to that restriction. With them, the customer's key encrypts the data that structured outputs store at rest.